A browser agent on the Claude API can downscale each screenshot and trim each tool result before first sending it, then rely on server-side context editing or compaction when older material has to go. Should the client shrink history itself, it can either restart from one summary message with nothing earlier replayed, or prune and discard all thinking blocks after the prune, which costs that reasoning. These are the approaches that remain valid on Claude models that run the preserved-thinking check, which compares the conversation as sent.